No organization-wide entry appears among an organization-owned plugin's installation settings while that plugin inherits its marketplace's default. Group entries are listed regardless, newest `created_at` first, and `target_type` narrows the result to `organization` or `rbac_group`. In the Claude Enterprise Plugins API, this listing needs an Enterprise Admin API key with `read:plugins` and comes from `GET /v1/organizations/plugins/{plugin_id}/installation_settings`. The Python SDK wraps it in the auto-paginating `installation_settings.list`.

```python
import anthropic

client = anthropic.Anthropic()
plugin_id = "plugin_01Hq3vX8kZcN2mB7pR4tY9wL"

for setting in client.organization.plugins.installation_settings.list(plugin_id):
    print(setting.installation_preference)
```